Hiro maintains a build pipeline that rewraps vendor `.deb` files with in-house version numbers, and his Ubuntu base image carries preference rules for many packages. He wants to be sure that the isolated machines keep the self-contained Claude Desktop build rather than drifting to the regular one.

The offline package of Claude Desktop on third-party (3P) for Linux has its own protection: it writes an apt pin, a preference rule for `apt`, that blocks standard versions. Two of Hiro's habits touch it:

- **His own pins.** A pin of his own on `claude-desktop` can override the pin that the package writes, so he checks the base image for one.
- **Repackaging.** If he repackages the file, he keeps `+offline` in its version.

On an installed device, `dpkg-query -W claude-desktop` shows the version, which ends in `+offline` for the offline package.